**The `items` entries of `anthropic_beta_rbac_roles`**

`items` is the read-only list returned by the `anthropic_beta_rbac_roles` data source in the Anthropic Terraform provider, a public beta. Every entry describes one RBAC (role-based access control) Role through five read-only attributes: `created_at`, `display_name`, `id`, `source` and `updated_at`. Two of them are timestamps. `created_at` is an RFC 3339 datetime string indicating when the role was created, and `updated_at` is a string in the same format indicating when the role was last updated.